**Q: Is there one TypeScript type covering the inputs of Claude Code's built-in tools? I keep hand-writing interfaces for Bash and file edits in my Agent SDK app.**

Yes. The TypeScript Agent SDK exports `ToolInputSchemas`, a union of the input types for built-in Claude Code tools, meant for type-safe tool interactions. It comes from the `@anthropic-ai/claude-agent-sdk/sdk-tools` entry point:

```typescript
import type { ToolInputSchemas, BashInput, FileEditInput } from "@anthropic-ai/claude-agent-sdk/sdk-tools";
```

The everyday tools are covered. File work uses `FileEditInput`, `FileReadInput`, `FileWriteInput` and `NotebookEditInput`. Searching uses `GlobInput` and `GrepInput`, and the web tools use `WebFetchInput` and `WebSearchInput`. The union also contains `AgentInput`, `AskUserQuestionInput`, `BashInput`, `MonitorInput` and `TodoWriteInput`. Note the naming: the `Edit`, `Read` and `Write` tools have input types prefixed with `File`.